Sending Claude requests to the `bedrock-mantle` endpoint of Amazon Bedrock from Java calls for a different backend class than using `InvokeModel` on `bedrock-runtime`. After adding `com.anthropic:anthropic-java-bedrock` to a project that uses the Anthropic Java SDK, a developer picks `BedrockMantleBackend` for the first endpoint and `BedrockBackend` for the second. Creation works alike for both, through either `builder()` or `fromEnv()`.

```java
// bedrock-mantle endpoint
AnthropicClient client = AnthropicOkHttpClient.builder()
    .backend(BedrockMantleBackend.fromEnv())
    .build();
```